**A test server address and a proxy together**

QA for a car-wash loyalty app runs against a stand-in server on port 8083, and the QA machines can reach it only through a proxy. The developer has been editing system network settings before each run to make the Claude calls land there.

The Anthropic Python SDK can express both requirements when the client is built. `base_url` sets the server address, and a `DefaultHttpxClient` passed as `http_client` carries the proxy. Both classes are imported from `anthropic`:

```python
from anthropic import Anthropic, DefaultHttpxClient

client = Anthropic(
    base_url="http://my.test.server.example.com:8083",
    http_client=DefaultHttpxClient(
        proxy="http://my.test.proxy.example.com",
    ),
)
```

If the address shouldn't be written into the code, the `ANTHROPIC_BASE_URL` environment variable is an alternative to the `base_url` argument. Using `DefaultHttpxClient` rather than a raw `httpx2.Client` preserves the SDK's default configuration, such as timeouts and connection limits.